**Matching a CrowdSec request to the right workflow**

Work on the CrowdSec Security Engine can take place on bare-metal/systemd, Docker or Kubernetes. One plugin in the Claude marketplace states in its listing that it detects the environment automatically, checks that the running CrowdSec version is up to date and comes from the official repository, and sends the user's request to the right operational workflow. The plugin making this claim is the CrowdSec skill for Claude.